# Pocket card: the two values a session update can give `budget`

For Claude Managed Agents, in beta on the Claude API, Claude Platform on AWS and Claude Models on Google Cloud (Anthropic managed), with the header `managed-agents-2026-04-01`. A budgeted session has a hard cap on list cost, its consumption at public list rates. An update supplies either a new limit or a null.

## A new limit (repeatable)

```json
{
  "budget": {
    "type": "limit",
    "max_list_cost": { "amount": "750", "currency": "USD" }
  }
}
```

- `"750"` is $7.50, since the amount is a string of US cents.
- The number may be above or below the current cap.
- It has to exceed the list cost consumed so far. Matching it or falling short returns a 400 error: `budget.max_list_cost must be greater than the session's consumed list cost`.

## A null (final)

Null removes the cap, and the session can never be given a new one. Anyone who needs extra room with a ceiling still in place should send a new limit.

| Language or tool | Removal syntax |
|---|---|
| Go | `Budget: param.NullStruct[anthropic.BetaManagedAgentsBudgetLimitParam]()` |
| PHP | `requestOptions: ['extraBodyParams' => ['budget' => null]]` |
| Rust | `.budget(Nullable::Null)` |
| Java | `.budget(Optional.empty())` |
| C# | `Budget = null` |
| Ruby | `budget: nil` |
| TypeScript | `budget: null` |
| Python | `budget=None` |
| CLI | `--budget null` |
| JSON | `"budget": null` |

## If the 400 appears

A rejected limit is a reason to pick a larger amount, one cent or more above the session's reported `usage.list_cost`. Falling back to null gives up the cap for the rest of that session's life.